**Questions and answers: the Anthropic Python SDK on Google Cloud, autumn 2026**

**When did the Google Cloud integration change endpoints?**
In version 1.16.0 of the Anthropic Python SDK, released 2026-10-20. That release switched the integration to the v1 endpoints and added the organization endpoint.

**Did 1.16.0 change anything else a Google Cloud user might notice?**
Yes, on the client side. Streaming responses arrive as server-sent events, each carrying an event name, and from 1.16.0 the client yielded events whose names it does not recognize. Code that handles stream events should expect names outside its known set. The release also made User Profiles generally available.

**Which release added Google-managed data controls?**
Version 2.14.0 (2026-11-24). It added them in two places: for Google Cloud projects and for user profiles.

**What else came with 2.14.0?**
Support for compliance review cases, notices and items.

**How did user profiles develop between those two releases?**
Version 2.1.0 (2026-10-21) added enforcement status, enforcement actions and a filter to user profiles. Version 2.4.0 (2026-11-02) added `user_profile_id` to both External Keys and Workspaces.

**Which version covers everything above?**
Version 2.14.0 or later. The v1 endpoints, the organization endpoint and general availability of User Profiles all date from 1.16.0, while the Google-managed data controls appeared more than a month afterward.